Is there a model on which "tell the agent what done looks like and let it iterate" has left beta? On Claude Platform the answer is no. That capability belongs to Claude Managed Agents and is called outcomes: a developer describes the goal and supplies a rubric (a markdown document of scoring criteria), and a separate grader returns feedback for the agent's next pass. Switching from `claude-opus-4-8` to `claude-fable-5-2`, for example, does not change its release stage, because outcomes are beta across every model.